**Agent Proxy in Claude Tag**

Agent Proxy is the network boundary between Claude Tag's sandboxes and outside systems in an Anthropic-hosted environment. Claude Tag, which is Claude working in Slack channels on Team and Enterprise plans, runs each channel task in an isolated sandbox, one per thread, and that sandbox holds no keys. When a task needs an outside system, the request crosses Agent Proxy, which checks it against the organization's rules and attaches the matching credential at that point. Neither the model nor the sandbox is handed the key.